**How to page through a session's threads on the Claude API**

These steps use curl and the List Session Threads endpoint of Claude Managed Agents, which is in beta.

1. Start with the plain request, which authenticates with your API key as a bearer token:

```bash
curl https://api.anthropic.com/v1/sessions/$SESSION_ID/threads \
    -H 'anthropic-version: 2026-10-21' \
    -H 'anthropic-beta: managed-agents-2026-04-01' \
    -H "Authorization: Bearer $ANTHROPIC_API_KEY"
```

2. Choose a page size. The optional `limit` query parameter is an int32 that caps the results per page. Without it you get up to 1000, and 1000 is also the highest value allowed, so `limit` can only make pages smaller.

3. Narrow the list if you want only some threads. The optional `statuses[]` parameter accepts `running`, `idle`, `rescheduling` and `terminated`. Send it once per status. When you omit it, threads of every status come back.

4. Read `next_page` in the response. It is an opaque cursor, a value that you hand back unchanged. Send it as the `page` query parameter to get the following page:

```bash
curl -G https://api.anthropic.com/v1/sessions/$SESSION_ID/threads \
    -d 'limit=100' \
    -d 'statuses[]=running' \
    -d 'statuses[]=rescheduling' \
    --data-urlencode "page=$NEXT_PAGE" \
    -H 'anthropic-version: 2026-10-21' \
    -H 'anthropic-beta: managed-agents-2026-04-01' \
    -H "Authorization: Bearer $ANTHROPIC_API_KEY"
```

5. Stop when `next_page` is null, which means that no more results remain.

The cursor is forward-only. If your program needs to show an earlier page again, keep the results that it has already fetched.